Whether a refusal gets retried in a stream can depend on your SDK language. With Python, Go, or PHP, a streamed Claude Haiku 5.5 refusal moves to a fallback model only if no output has come yet. With TypeScript, C#, Java, or Ruby, it's never retried in a stream. The reason is that refusals on Claude Haiku 5.5 come without a credit token. These rules belong to client-side fallback, the beta middleware for Messages API calls, so check the stop reason even when it's installed.